Correcting course in Claude Tag, where Claude works on tasks in Slack threads, is done with a new reply in the thread. Claude responds to replies, while edits reach it only as notes and a deleted reply doesn't reach it at all. The same new reply is the way to walk back a message that Claude has already read.